Sales staff at a furniture wholesaler want an agent that pulls customer records from their CRM, which offers its tools through an MCP server. The developer follows the hosted Managed Agents steps for the MCP connector and for storing the token in a vault, and asks what else the company's self-hosted Claude Managed Agents server requires.

It requires a setting first. A self-hosted Claude Managed Agents server keeps an allowlist for MCP servers, and the CRM's MCP host has to be added to it. The CRM signs in with OAuth, which brings a second entry: to use OAuth credentials, the host of the token endpoint must be added too. If the token endpoint sits on a different host from the MCP server itself, the developer adds both hosts.